A patent-search firm has built its literature-review agent on Claude Fable 5. The founder wants to try the newer model but worries that it will raise the per-token bill or hold fewer documents.

Claude Fable 5.1 (`claude-fable-5-1`) launched on September 1, 2026 as the successor to Claude Fable 5 for long-running agentic coding, knowledge work, and research. Its launch price was $10 / $50 USD per million tokens (MTok), the same as Claude Fable 5. It came with a 1M token context window by default, 128k max output tokens, and always-on adaptive thinking. The firm selects it by sending `claude-fable-5-1` as the model name.

Anthropic launched Claude Mythos 5.1 (`claude-mythos-5-1`) the same day with those same limits, thinking mode, and price. That model was for Project Glasswing participants, so a firm outside the project would choose Claude Fable 5.1.